Stateful sessions whose transcripts remain until you delete them, and no ZDR (zero data retention) eligibility apart from self-hosted use under Legacy ZDR: these are the data-handling terms of Claude Managed Agents. The feature, together with its prebuilt workers for `self_hosted` environments, is offered in beta on two platforms, Claude Platform on AWS and the Claude API. Its beta header is `managed-agents-2026-04-01`.